**Briefing: questions on Anthropic's "Find bugs before you ship them" advice**

*Where does this advice come from?*
It is the third recommendation in "Preparing your security program for AI-accelerated offense," which Anthropic published in the week it announced Project Glasswing, its effort to put the cybersecurity capabilities of Claude Mythos Preview to defensive use.

*What assumption does it ask organizations to make?*
Anthropic says to assume that bugs which reach production will eventually be found. It follows that security testing needs to happen well before production.

*If a team can adopt only one item, which should it be?*
Anthropic picks AI vulnerability scanning: "If you implement one thing from this section, implement this." The logic is to scan your own code and systems with the same kind of model an attacker would use, before the attacker does.

*What does that scanning require?*
Three things are needed: an isolated agent, a verification step that filters noise, and a path into the triage process the team already has. According to Anthropic, this can be done with an LLM today.

*How does the advice treat staging environments?*
Teams should add automated penetration testing to the continuous delivery pipeline. Staging can then receive the same scanning that attackers will direct at production systems.

*Is there a baseline for how products should be built?*
Anthropic recommends adopting Secure by Design practices. It describes CISA's pledge commitments as a reasonable minimum bar and lists three of them: transparent vulnerability reporting, no default passwords, and multi-factor authentication by default.